A logistics planner sees a correctly written total showing an error, while a nearby cell shows a suspicious zero. Both trace back to B1, which links to another workbook. Anthropic's xlsx skill, in the anthropics/skills repository, describes these side effects of a `not_computed` formula, its term for one that LibreOffice cannot evaluate when `recalc.py` recalculates the file. A sound formula depending on such a cell, directly or not, reports `#NAME?` too, and Claude is to leave it and tell the user. A cell that tests one gets LibreOffice's fallback:

```
IFERROR(B1,0)
```

That accounts for the planner's zero. The skill adds that a value kept in a listed cell may be stale, and it tells Claude to say so.